When a support team's human agents keep answering nearly the same question and have little time left for harder cases, Claude can take over the similar questions and process them efficiently in large numbers. The people on the team can then turn to complex problems. This situation, a high volume of repetitive queries, is a key sign that customer support automation with Claude fits.